Which document applies when existing code uses an earlier Claude version and the target is Claude Sonnet 5.6? The target model decides it, because Anthropic names each Claude Platform migration guide after the model or models being adopted. Sonnet does not share its guide with Claude Opus 5.6, although the two have a matching version number. The developer in this situation should read the dedicated Claude Sonnet 5.6 migration guide.